**Reading the server log while enabling workload authorization grants**

Two moments in the setup of workload authorization grants (beta, self-hosted Claude Managed Agents) are decided by log output. Grants are how the server gets an OAuth access token per agent for a protected MCP server.

**Before you edit settings: the `/v1/agents` line**

List agents through the API, then find that call's `request` line for `/v1/agents` in a server's `info`-level log.

| What the log shows | What to do |
|---|---|
| Status `200`, no `workspace` field | Continue with the standard steps. |
| No such line | Fix the call or the log level, then repeat. |
| Any other status | Fix the call or the log level, then repeat. |
| A `workspace` field | Stop. The standard steps can open other hosts. Use the rules for `config.mcp.allowed_hostnames` in the documentation in your release's archive. |

**After the restart: three outputs per server**

Restarting is the final step, and every server must log all of these:

- your `mcp.allowed_hostnames` list
- `workload authorization grants are signed`
- `cma-server listening`

Check each server's log separately, since the requirement applies to each one.

**Comparing the logged host list with your intent**

Read the list entry by entry. An entry such as `mcp.example.com:443` names its port; one that lacks a port permits all ports on that host and should be replaced with the ports in use. If your new entries are absent, see whether `CMA_MCP__ALLOWED_HOSTNAMES` is set. The variable takes precedence over the settings file even with an empty value, so it needs the same change. For a newly added private host, also confirm that its name, with no port, is under `mcp.private_hostnames`, provided that you control its DNS records.